Before her team adds anything to Claude, operations lead Marguerite records it in a shared spreadsheet. One column asks how many tools each add-on provides and what they are named. A support engineer has asked for a way to look up Infobip's docs, so she needs to fill in that row.

The add-on in question is the Infobip Documentation plugin, whose page on the Claude marketplace is claude.com/marketplace/plugins/infobip-documentation. Under the heading "Tools", the listing shows a single entry:

```
explore
```

Marguerite therefore writes "1" for the count and `explore` for the name, in lowercase as the listing has it. In the description column she notes what the listing says of the plugin as a whole: it lets users search and browse Infobip docs from Claude, including product documentation, API guides, setup instructions and release notes.